The Snowflake MCP server, offered in the Claude marketplace on claude.com, lets its users execute SQL queries by writing in natural language. According to the server's listing, this capability makes analytics "accessible to all including business users." The same server can be used to retrieve structured and unstructured data from a user's Snowflake account.